**Q: In the Claude API's beta Google-managed data controls, is there one overall status per user profile? I was planning to check a single field.**

A single field won't cover it, because status is reported per region and per control. Each region has a status for the `cmek` (customer-managed encryption key) control, typed `BetaGoogleManagedCMEKRegionStatus`, and one for the `storage` (customer-owned storage) control, typed `BetaGoogleManagedStorageRegionStatus`. Both are unions discriminated by `type`, and each has five variants.

Those variants include not configured, pending and active. For `cmek` these three are `BetaGoogleManagedCMEKRegionNotConfigured`, `BetaGoogleManagedCMEKRegionPending` and `BetaGoogleManagedCMEKRegionActive`. For `storage` they are `BetaGoogleManagedStorageRegionNotConfigured`, `BetaGoogleManagedStorageRegionPending` and `BetaGoogleManagedStorageRegionActive`. Each union has two further variants that your code also needs to handle.